**Three conventions in the pre-meeting skill, compared**

The `pre-meeting` skill in Anthropic's Claude for Financial Advisors plugin gathers client data from many connected systems, and it applies a named convention to each of three problems.

| Convention | Problem | What Claude is told to do |
|---|---|---|
| Connector Placeholder | A system may not be connected | Look for its tools first; if absent, say where the data would have come from, offer paste, upload an export or skip, and keep going |
| Ask-Once, Then Route | Two connected tools could supply the same data, such as two CRMs or two portfolio platforms | Identify the household in one system, ask once which is the book of record, then read only the system named |
| Magnitude-Conflict | Pulled figures for one household differ by orders of magnitude | Name the conflict and leave the outlier's figures out of every table and total |

Each convention has details the table omits. Under the placeholder rule, defined in the plugin's onboarding skill, Claude should not guess at a prefix like `mcp__orion__*`, since real connector tool names use opaque prefixes. An unconnected custodian or research platform is simply omitted, with nothing pasted in.

The routing rule calls for a single question that covers every overlap, and reads that don't overlap go out as usual. Two routes are fixed and need no question. The CRM's household record is the book of record, and the meeting-intelligence tool only colors it. The held-away alts check reads an alts platform only when the document doesn't already read its holdings.

The magnitude rule is the extreme case of a broader one: when two pulled systems disagree on any material fact, Claude raises it with the advisor as a blocking question before finalizing the brief and does not present both versions.